**Tribe AI before and after: a comparison of working methods**

Anthropic's case study on Tribe AI, a company that builds AI products for large enterprises and uses Claude itself, reported several changes in how work gets done. The table sets the earlier situation beside the later one.

| Area | Earlier | At the time of the case study |
|---|---|---|
| New engineer's first code change | Three to four months | Under five days |
| Production agent running in a customer's environment | Six months | About one month |
| Where project context came from | Meetings, handoffs, what was in someone's head | A shared knowledge system of recorded decisions |
| How the CEO could get data | Tempted to send Slack messages to the team | Talks to a go-to-market analyst agent |

CTO Pooja Brown explained the onboarding row. Tribe measured the time from joining to first PR (pull request, a proposed code change), and skilled hires still needed months. She attributed the drop to frontier models like Claude giving Tribe the tools and access to hand engineers the right context.

The shared knowledge system is, in Brown's words, "essentially a Git-based brain." Decisions are recorded as engineers make them, and a person who joins the project plugs into that record. By day three, she said, newcomers know exactly what they need to be doing.

The last row comes from CEO Jaclyn Rice Nelson, who said CEOs can create a lot of chaos for their teams. Tribe built the analyst with Claude, and she said she can now run into her next investor meeting with all the data at her fingertips. Her stated purpose was "preserving team focus."